A network engineer at a manufacturing firm gets a request from the operations group: they want Claude to use the inventory and scheduling servers that sit behind the company firewall. His first worry is that this means punching holes in the firewall so outside traffic can come in.

MCP tunnels on Claude Enterprise avoid that. According to Anthropic's Claude changelog, they let an organization connect Claude to MCP servers inside its private network without opening inbound firewall ports. The servers stay where they are, and one tunnel can link out to several of them.

In practice, the firm's infrastructure team runs the tunnel software inside the network, and members then use those servers as custom connectors. The feature is generally available on Claude Enterprise, access comes through the Anthropic account team, and HIPAA-ready organizations cannot use it.